**Native Claude Code binary in Agent SDK 0.2.113**

Version 0.2.113 of the Claude Agent SDK for TypeScript changed what the SDK launches as its subprocess. From that release, it spawned a native Claude Code binary. Earlier releases had run bundled JavaScript in that role. The binary was delivered through a per-platform optional dependency, replacing the JavaScript that used to come bundled with the SDK.